Having no grading criteria yet should not push a single-deliverable job in Claude Managed Agents (beta) away from outcomes, which are tasks scored by a separate grader. Consider what is available. With an example of good work, such as last quarter's accepted dataset, Claude can be asked to analyze it, and the analysis becomes the criteria. With only a task description, a first draft can be written from it and marked for tuning. Either result fills the required `rubric` field of `user.define_outcome`.